An integrations manager is simplifying a customer service system, but one of its agents belongs to a partner company. He asks whether a consolidation has to swallow that one too.

The single loop plan in the support-desk example of Anthropic's single-agent-loop-kit repository shows a case where it did not. In the "as-tool" example run, audited 2026-10-09, the claims subagent received the verdict `keep`, at high confidence. In the example, an outside insurer runs that agent and requires the claim record to be the customer's own conversation with its agent. The evidence included a multi-turn handoff in `orchestrator.py`.

As a result, the plan lists `handoff_to_claims` and `ClaimsSession` as pieces that stay while other routing code goes away. It also marks the claims prompt as off limits: "Not ours to edit: `claims.md` (Harbor Mutual's prompt)."